**Agent hosting options for teams on Vertex AI or Foundry**

A team that calls Claude through Microsoft Foundry or Vertex AI cannot use Managed Agents there, and cannot use self-hosted sandboxes either. Amazon Bedrock closes half of the gap: it offers Managed Agents in beta, with fewer features and through a different SDK client, but not the sandboxes. To have both betas together, the team needs Claude Platform on AWS or the first-party Claude API.